Someone who wants to clear out old chats or give a chat a better title can do both without leaving Claude. Removing or retitling one conversation at a time is supported, and so is deleting a batch of conversations in a single action. These options belong to the consumer products, such as Claude Free, Pro and Max, and extend to Claude Code when it is used by an account on one of those plans.